**Reference card: packages and stream idioms for beta tool calling in the Anthropic Java SDK**

This card covers requests in which a Java class, such as `GetWeather`, is offered to Claude as a tool.

*Where each type lives*

| Needed for | Import |
|---|---|
| `MessageCreateParams`, `BetaMessage`, `BetaStopReason`, `BetaToolUseBlock` | `com.anthropic.models.beta.messages.*` |
| `Model` | `com.anthropic.models.messages.Model` |
| Disabling the local schema check | `com.anthropic.core.JsonSchemaLocalValidation` |

*Opening request.* It goes through `client.beta()`, and the reply is a `BetaMessage`.

```java
MessageCreateParams.Builder createParamsBuilder = MessageCreateParams.builder()
    .model(Model.CLAUDE_OPUS_5_6)
    .maxTokens(2048)
    .addTool(GetWeather.class)
    .addUserMessage("What's the temperature in New York?");

BetaMessage response = client.beta().messages().create(createParamsBuilder.build());
```

*Variant.* The SDK normally validates the schema it derives from the class. Writing `.addTool(GetWeather.class, JsonSchemaLocalValidation.NO)` hands that task to the API for this tool only.

*Is another round needed?*

```java
response.stopReason().map(BetaStopReason.TOOL_USE::equals).orElse(false)
```

Use this as a `while` condition. With `Model.CLAUDE_OPUS_5_6` as above, Claude can follow one set of tool results with a request for further tools. Hold on to the builder rather than the built parameters: each turn is appended to `createParamsBuilder`, and `build()` is called anew before every `create(...)`.

*Selecting blocks by type.* A reply's content is a series of blocks, and `flatMap` retains those of one kind.

```java
// Tool calls, inside the loop
response.content().stream()
    .flatMap(contentBlock -> contentBlock.toolUse().stream());

// Final answer, after the loop
response.content().stream()
    .flatMap(contentBlock -> contentBlock.text().stream())
    .forEach(textBlock -> IO.println(textBlock.text()));
```

`IO.println` reflects the JDK 25 style. On an earlier JDK, substitute `System.out.println`.